"That address is registered by a connected authorization server. Enter your gateway's address, or remove the server first." comes from the **Connect a gateway** dialog in Claude Tag's **Federated agent access**. The address entered is a connected authorization server's token endpoint or audience, for example a server whose **Issuer URL** is the bare host `https://auth.example.com`. Enter the host that the gateway answers on. To use the contested address for a gateway, first click **Remove** in the server's row of the **Authorization servers** table.